# Code review: a script that tidies `~/.claude`

A developer proposed this script to reclaim space from Claude Code's home directory:

```bash
cd ~/.claude
rm -rf jobs daemon agent-memory
rm -f .credentials.json
rm -f history.jsonl
rm -f stats-cache.json cache/changelog.md
rm -f remote-settings-consent.json
```

**Lines 2 and 3: remove these from the script.** All four targets are state that should be kept. `jobs/` and `daemon/` hold background session state, `agent-memory/` holds subagent memory, and `.credentials.json` holds your login credentials. Among the extra files that Claude Code features leave in `~/.claude/` beyond its documented application data, caches and lock files are the ones that are safe to delete.

**Line 4: confirm the intent.** `history.jsonl` stores each prompt you've typed, with its timestamp and project path. Up-arrow recall, `Ctrl+R` history search and `!` shell-command completion all draw on it. Claude Code's retention sweep (the cleanup by age under `cleanupPeriodDays`) normally leaves it for you to delete. When the HIPAA configuration applies to your sessions, every sweep drops entries past that cutoff.

**Line 5: know what they hold.** `stats-cache.json` has the aggregated token and cost counts that `/usage` displays. `cache/changelog.md` is the cached changelog behind `/release-notes`, and it's refreshed in the background. The sweep removes neither, so both remain until you delete them.

**Line 6: this is a record of approvals.** `remote-settings-consent.json` keeps a hash, per organization or per gateway, of server-managed settings that need approval, such as hooks. It covers settings that you approved and those that Claude Code applied without asking. Claude Code keeps the file until you remove it.